Two private-equity funds of similar size both invest in education services, and an adviser selling a tutoring company is trying to judge which of them is keener to do a deal soon.

The buyer-list skill in the Investment Banking plugin of Anthropic's anthropics/financial-services repository has a note for this comparison. For financial sponsors, its term for private-equity and other financial buyers, it advises checking fund vintage and deployment pace, meaning how old the fund is and how quickly it has been putting its money to work. The reason given is that a fund nearing the end of its investment period may be more motivated. The skill says "may", so it treats timing as a possible sign of motivation. The adviser would look up both measures for each fund and note which one is closer to the end of its investment period.